**Printing a Claude reply fragment by fragment in Java**

For a terminal tool where the answer should appear progressively, the job is to pull text fragments out of the `RawMessageStreamEvent` objects and write each one as soon as it arrives. With the Anthropic Java SDK, start from the `StreamResponse` that `client.messages().createStreaming(params)` returns, flatten the events down to content block deltas, flatten those down to text deltas, and print them.

```java
streamResponse.stream()
    .flatMap(event -> event.contentBlockDelta().stream())
    .flatMap(deltaEvent -> deltaEvent.delta().text().stream())
    .forEach(textDelta -> System.out.print(textDelta.text()));
```

The calls doing the filtering are `event.contentBlockDelta()` and `deltaEvent.delta().text()`. Run the chain inside the try-with-resources block that opened `streamResponse`.